An animation studio's script-breakdown tool runs in containers on EKS, on AKS and in a render-farm cluster in the basement. A few other services identify themselves through SPIRE. The platform lead would like all of them to call the Claude API directly with no stored key.

Workload Identity Federation (WIF) exchanges a signed identity token for a short-lived Anthropic token, and each of these environments has a supported token source:

* **EKS on AWS:** EKS projected service-account tokens.
* **AKS:** Entra Workload ID, through Microsoft Entra ID.
* **Self-managed or on-premise Kubernetes:** projected service-account tokens.
* **SPIFFE workloads:** JWT-SVIDs from SPIRE, from Idira Secure Workload Access, or from another conformant issuer.

Setup starts in the Claude Console's **Connect workload** wizard, which requires the admin role. It has tiles for AWS, Microsoft Entra ID and Kubernetes, and SPIFFE goes under **Custom OIDC**.